An organization that sends some Claude requests to US-only inference and others through global routing may want to see how much each one consumes and costs. For instance, a batch can mix the two, since every request in it may carry its own `inference_geo` value. Claude Platform reports on this through the Usage and Cost Analytics API, which follows both usage and cost per inference geo.